Elena administers the systems at a software agency. A developer wants to start passing tracing information with each request to the team's Model Context Protocol (MCP) servers, and Elena asks what that information might contain and whether it needs special handling.

MCP proposal SEP-414 (created 2025-04-25, Final) covers this in its security implications. The proposal documents carrying OpenTelemetry trace context in the `_meta` field under the keys `traceparent`, `tracestate` and `baggage`. It notes that this trace context may include correlation IDs, and says implementations should follow existing data-handling guidance appropriate to their environment.

In practice, Elena applies whatever data-handling guidance her agency already uses to the trace values in `_meta`. SEP-414 is preserved as a historical record, so any authoritative requirements come from the current MCP specification.